A bookkeeper for a staking business opens a new client's records and finds one wallet crowded with tiny fee and reward entries. He would rather see them grouped by day or by month.

The last step of the `tres-onboarding` skill in the TRES Finance plugin for Claude Code, Step 8, is Rollup Rules. A rollup rule consolidates small sub-transactions, such as gas fees and staking rewards, into cleaner aggregated entries. Claude invokes the `tres-rollup-rules` skill, which helps him identify wallets with high transaction volume and create daily or monthly rollup rules for them.

Not every entity has such wallets. If none of them need rollup rules, Step 8 is skipped and Claude goes on to the closing summary.